Mandatory qualifications form the second check in the go/no-go reference of the grant-rfp-writer skill in Anthropic's Small Business plugin. The reference defines them as requirements written with "shall," "must," or "will be required to," and treats them as disqualifiers, not preferences. It lists the common ones that end bids: past performance thresholds, licensing, bonding (bid, performance and payment), insurance, facility or personnel clearances, named key personnel, a DCAA-adequate accounting system for some cost-reimbursement work, and match or cost share. Clearances carry long lead times and are frequently fatal to a first-time bidder.